The value `"environment_archived_error"` shows up in the Claude API's example deployment run, the record returned by the beta Run Deployment Now endpoint. It is the `type` member of a small nested object, paired with a `message` member, and that object sits under the key `error`:

```json
"error": {"message": "message", "type": "environment_archived_error"}
```

This example record is part of a 200 response.